`command_name` and `command_source` are two input fields of Claude Code's `PreSkillShellCommand` hook (v2.1.332 or later), which fires before a shell command that runs while a skill or command loads. `command_name` gives the name of whatever is loading, for example `pr-summary`; a plugin's skill looks like `my-plugin:deploy`. `command_source` reports the origin, with values such as `userSettings`, `projectSettings`, `policySettings`, `plugin`, or `builtin`. For a plugin's skill, the pair looks like this:

```json
{
  "command_name": "my-plugin:deploy",
  "command_source": "plugin"
}
```